**Which copy runs when personal and project names match in Claude Code**

If the repository and your personal setup each define something with the same name, and no organization-managed version exists, the winner depends on what it is. The personal copy takes priority when the item is a skill, while the project copy takes priority when it is a subagent. One case avoids the clash entirely, because Claude Code puts the plugin's name in front of it and leaves it usable alongside your own skill: the plugin skill.